**Influencer content in marketing-claims-review**

In Anthropic's claude-for-legal repository, the marketing-claims-review skill lists influencer content among its disclosure overlays, the fact patterns that put copy inside an additional disclosure regime. For this pattern the skill tells Claude to research three kinds of current requirement: tagging, clarity and conspicuousness. The research is tied to the particular channel and the particular audience of the content under review.